**From roughly 280 person-hours to about 20**

About 20 person-hours were enough to complete a research design that had been estimated to need roughly 280. The work was done with Claude, and the figures come from the Claude customer story about Prosper Global, a humanitarian organization running more than 200 programs in 30+ countries. This research design belonged to Prosper Global's monitoring, evaluation, and learning function, abbreviated MEL. The 280 figure was an estimate of the effort required.